A typo in the model ID inside `params` makes `client.Messages.New(ctx, params)` fail in the Claude API Go SDK, and so does pointing at a resource that the API cannot find. The fix lies in the request, because this failure is not a retryable one. Go code recognizes it by unwrapping `err` into an `*anthropic.Error` and finding 404 in `StatusCode`.

```go
var apierr *anthropic.Error
if errors.As(err, &apierr) && apierr.StatusCode == 404 {
    // check the model ID or resource
}
```